`baseline_task()` is the unoptimized tool-use loop in the Claude Cookbook's latency guide, written with the `anthropic` Python SDK (2.2.0 or later). Each pass calls `client.messages.create`, where the cookbook's `cfg` object supplies the model, effort, and thinking settings and `MAX_TOKENS` is the notebook's output limit. The reply's full content, thinking blocks included, joins the history as the assistant turn.

```python
m = client.messages.create(
    **cfg.kwargs(), max_tokens=MAX_TOKENS, system=prompt, tools=tools, messages=history
)
history.append({"role": "assistant", "content": m.content})
uses = [b for b in m.content if b.type == "tool_use"]
```

The loop then runs the requested tools, sends back their results, and repeats until the model records an answer.